# Controls, attestations and the activities that record them

Security posture activities in the Claude Compliance API rest on two terms. A *security control* is a single recommended setting or practice, such as `directory_sync_enabled`. An *attestation* is a statement about a control that a person has recorded. When an attestation is made or changed, the Activity Feed carries an activity of type `org_security_control_attestation_updated`.

Three fields of that activity follow from the vocabulary. `control` names the control concerned. `action` reports what happened to its attestation; `attested`, for instance, marks the recording of an attestation on a control that lacked one. `status` gives the value of the attestation. One such value is `accepted_risk` (Accepted risk), under which the control is not in place and the organization accepts that risk. An activity with `action` set to `attested` therefore does not by itself show that a control is in place, and `status` has to be read alongside it.

For an `attested` activity whose `actor` is a `user_actor`, the `user_id` and `email_address` inside `actor` identify who attested, next to an `ip_address` and `user_agent`. The activity's `created_at` is when that person attested.

The `activity_types[]` parameter selects these activities alone from the feed:

```bash
curl --fail-with-body -sS -G \
  "https://api.anthropic.com/v1/compliance/activities" \
  -H "x-api-key: $ANTHROPIC_COMPLIANCE_ACCESS_KEY" \
  -H "anthropic-version: 2026-10-21" \
  --data-urlencode "activity_types[]=org_security_control_attestation_updated" \
  --data-urlencode "created_at.gte=2026-10-20T00:00:00Z" \
  --data-urlencode "order=asc" \
  --data-urlencode "limit=5000"
```

In this call nothing created before 2026-10-20T00:00:00Z is read, since `created_at.gte` fixes the earliest timestamp. Results begin with the oldest activity because of `order=asc`.